# Decision record: adopting refusal fallback in our TypeScript chat backend

**Context.** Some Claude responses stop with `stop_reason: "refusal"`. We want those requests tried on other models without writing a retry loop.

**Decision.** We adopt `betaRefusalFallbackMiddleware()`, the beta middleware in the Claude TypeScript SDK. Requests carry their state in the `fallbackState` option:

```typescript
const options = { fallbackState: new BetaFallbackState() };
```

We must provide the fallback list ourselves because there is no default. A refusal of any category starts the sequence, and entries are tried in the order written.

**Consequence: entries are self-contained.** Every retry is our original request combined with one entry. Nothing set by an earlier entry is inherited, so a setting needed in two retries appears in both entries.

**Consequence: streamed refusals get a handler.** We replace the default `onError`, which only logs. It is called when a streamed refusal reaches our code, and we branch on `kind`, which is `no_credit_token`, `chain_exhausted` or `request_failed`.

**Consequence: non-streaming callers inspect the message.** A returned message opens with a `fallback` block per handover, so the first block may not be text. (The PHP SDK differs, adding blocks only for retries that carried a credit token.) Its `usage` belongs to the last request. When every entry has been refused, the last refusal comes back unchanged, so callers still check `stop_reason`.